A test run pasted a block of junk text into a recipe agent's notes. Lena fixed the current note, but an older state in the history still bothers her. In her Rust editor she searches the history client for `delete` and finds nothing.

The method does not exist. In the Anthropic Rust SDK, the beta client `client.beta().memory_stores().memory_versions()`, which covers the versions in a memory store, has only `retrieve`, `list` and `redact`. It has no create, update or delete method. The one call that sends a `POST` for a version is `redact(MemoryVersionRedactParams)`:

```rust
// params: MemoryVersionRedactParams
// returns BetaManagedAgentsMemoryVersion
client.beta().memory_stores().memory_versions().redact(params).await
```

It goes to `POST /v1/memory_stores/{memory_store_id}/memory_versions/{memory_version_id}/redact`. Awaiting it gives Lena a `BetaManagedAgentsMemoryVersion`, the same type that `retrieve` returns.